Organization provisioned skills are skills that an organization Owner deploys for all users on a Claude Team or Enterprise plan. A skill is a folder of instructions, scripts, and resources for a specialized task. Provisioned skills appear automatically in every team member's skills list, and they can be set as enabled or disabled by default. Provisioning distributes approved workflows consistently, keeps teams on standardized procedures, and deploys new capabilities without individual uploads.